# Troubleshooting: a new Message Batch shows no results and no finished requests

**Applies to:** the Message Batches API in the Claude API, after a call to `POST /v1/messages/batches`.

**Symptom.** The call returned HTTP 200, but `results_url` is null and `request_counts` shows all of the requests under `processing`.

**Cause.** This is the expected state of a batch that has not ended. The create call returns a Message Batch object that describes the batch, made up of `id`, `type` (fixed at `"message_batch"`), `processing_status`, `request_counts`, `results_url`, `created_at`, `expires_at`, `ended_at`, `cancel_initiated_at` and `archived_at`. The model's answers are not among those fields. Processing begins immediately and can take up to 24 hours.

**Why the counts do not move.** `request_counts` has the keys `processing`, `succeeded`, `errored`, `canceled` and `expired`. A request starts as `processing` and is moved to another key only once the whole batch has finished processing, so the tallies do not track requests one by one as they finish. Their sum always equals the total number of requests.

**Why there is no URL.** `results_url` is specified only once processing ends, which happens when every request has succeeded, errored, been canceled or expired. It then points to a `.jsonl` file. On the Claude API an example value looks like this:

```
https://api.anthropic.com/v1/messages/batches/msgbatch_013Zva2CMHLNnXjNJJKqJ2EF/results
```

**What to do.** Wait for `processing_status` to become `"ended"` before reading results. Results in the file are not guaranteed to follow the order of the requests, so match them using the `custom_id` that you gave each request.